# Decision Guide: Which Grader Fits Which Criterion?

This guide covers choosing a grader (something that turns model output into measurable feedback) when evaluating prompts for Claude on Google Cloud's Vertex AI, following Claude Academy's course on that platform.

**First, write the criteria down.** Clear evaluation criteria come before any grader is implemented. They answer the question of how you will know that a prompt is producing good outputs. For a code generation prompt, three example criteria are:

- Format: only Python, JSON or regex comes back, with no explanation.
- Valid Syntax: the generated code is syntactically valid.
- Task Following: the response addresses the user's task directly, with accurate code.

**Then match each criterion to a grader.**

| Your situation | Grader | Reason |
|---|---|---|
| A program can perform the check | Code grader | Custom code handles length, required or unwanted words, JSON, Python or regex syntax, and readability scores. |
| The check needs flexible judgment | Model grader | Another AI model assesses the quality of the output. |
| You want the widest freedom in criteria | Human grader | People can review against any criteria, but manual scoring is slow and tedious. |
| Two versions of an output must be compared | Model or human grader | Both can make this comparison. |

Applied to the code generation prompt, Format and Valid Syntax work well with a code grader. Task Following is better assigned to a model grader, because the flexibility of that approach suits the question of whether the code does what the user asked.